**The `Dangerous rm operation not ruled out` reason in Claude Code**

`Dangerous rm operation not ruled out` begins a reason that a Claude Code permission prompt can give:

```text
Dangerous rm operation not ruled out — the shell may read this command differently than it was parsed
```

It means the shell may read the command differently than Claude Code did, so a removal could sit in a part that went unchecked, even when the command contains no `rm`. In the `auto` or `bypassPermissions` permission mode, the same check can produce a denial with this sentence:

```text
This command could not be checked for dangerous rm operations: the shell may read it differently than it was parsed.
```